**Is Client ID enough for a single-tenant Entra app in Claude Desktop? And what about a provider with no discovery document?**

Both cases need extra fields on the managed MCP server, under **Bring your own client**. For a single-tenant Microsoft Entra app, enter your Directory (tenant) ID in **Tenant ID**, which also requires **Scope**. GCC High and DoD tenants are the exception: leave **Tenant ID** empty and put the tenant's issuer in **Authorization server**:

```
["https://login.microsoftonline.us/<tenant-id>/v2.0"]
```

For an identity provider that publishes no discovery document, fill in **Authorization URL** and **Token URL**, both HTTPS endpoints and always as a pair. Those two fields are hidden when **Tenant ID** or **Authorization server** is set.